# Worked Example: Tracing a Lot Through Infor M3 with Claude for Manufacturing

Suppose a plant runs Infor M3 as its ERP (enterprise resource planning system), and a user asks the Claude for Manufacturing plugin where one lot of a part is and whether any of it has shipped. The plugin's file `shared/erp-connectors.md` determines which calls apply and how far their answers can be trusted.

**Identify the part.** The part master comes from `MMS200MI_SearchItem` and `MMS200MI_GetItmBasic`, the counterparts of NetSuite's `item` and `assemblyitem`. `MMS200MI_GetItmWhsBasic` and `MMS200MI_GetItmWhsBal` describe the item at a warehouse.

**Find the stock.** `MMS060MI_List` gives on-hand quantities by location and lot, corresponding to `inventorynumber` and `location` in NetSuite. Its `BatchNumber` field is the lot.

**Look at what went out.** Sales orders are read with `OIS100MI_SearchHead_LimitedOutput` (NetSuite's `salesorder`). Shipped lines are read with `MWS411MI_LstDelLnByOrd` and `DRS100MI_LstShipment` (NetSuite's `itemfulfillment`).

**Mark the limit.** The M3 calls do not output the lot on a shipment, and the same holds for receipts. Lots on hand and lots on work orders can be read, but whatever shipped or arrived by lot counts as unverified until it is confirmed.

**Report the gap.** For an input that M3 cannot supply, the skill is told to use the fallback it has for that one input when the ERP is not connected, and to name the input and the reason in its output. The part, stock and order data still come from M3. Had a tool call returned an error, the instruction would be to tell the user and turn to a file export.